**Why editing a theme in `/theme` can produce a copy**

Suppose a Claude Code user opens `/theme`, changes a color in a theme, and finds the result stored as a copy in their own themes directory, `~/.claude/themes/`. This happens when the theme came from a plugin. Claude Code doesn't write changes into the plugin's file, because themes bundled with plugins are read-only, so the personal copy is what holds the modification.